**Worked example: the square root of 1764 through Claude and Wolfram Alpha**

This trace follows one question through the Claude Cookbook's Wolfram Alpha recipe of April 3, 2024. The recipe is written in Python with the `anthropic` SDK, names `claude-haiku-5-5` as its model, and defines a tool called `wolfram_alpha` that queries the Wolfram Alpha LLM API. The steps describe the recipe's recorded run.

**1. The user asks.** The message was "Calculate the square root of 1764."

**2. Claude requests the tool.** The first response had stop reason `tool_use`. Claude wrote the value of the `search_query` parameter itself, trimming the sentence to its mathematical core:

```json
{
  "search_query": "square root of 1764"
}
```

Shortening was not automatic. When the user asked "What is the distance between Earth and Mars?", Claude sent that question on unchanged.

**3. Wolfram Alpha replies.** The tool result was plain text divided into labeled sections. It began like this:

```
Query:
"square root of 1764"

Input:
sqrt(1764)

Result:
42
```

More followed: an image URL for a number line, the Wolfram Language code `NumberLinePlot[42]`, the number name "forty-two", both second roots (42 and -42), a plot of the roots in the complex plane, and a link to the Wolfram|Alpha website result.

**4. Claude answers.** The second response had stop reason `end_turn`. From all of that material Claude produced one sentence: "So the square root of 1764 is 42."

The exchange therefore took two Claude responses, one to ask for the tool and one to give the answer, with the tool result between them.